**Where the rules about folders live**

Scattered through a weather-analytics startup's worker code are three separate pieces: a constant for the base folder, a function that checks file paths, and a routine that fetches skills. The worker serves a self-hosted Claude Managed Agents environment, a beta feature on the Claude API and Claude Platform on AWS (header `managed-agents-2026-04-01`).

The Python, TypeScript and Go SDK helpers gather these concerns in `AgentToolContext`, the execution context for tool calls. It defines the working directory and the path policy, and it can download the session's skills. `EnvironmentWorker`, the end-to-end worker helper, manages the context automatically. With the session tool runner, you set it up yourself.

One limit matters. The path confinement is a guardrail for the file tools (`read`, `write`, `edit`, `glob`, `grep`) only. It is not a sandbox, and it does not constrain `bash`.